AWS's Bedrock client is a separate package from Anthropic's client SDKs, and the examples that list available models on Amazon Bedrock depend on it. In TypeScript, C# and Go, it is installed with these commands respectively:

```bash
npm install @aws-sdk/client-bedrock
dotnet add package AWSSDK.Bedrock
go get github.com/aws/aws-sdk-go-v2/service/bedrock
```

A Java project adds `software.amazon.awssdk:bedrock` to its build, and a Ruby project adds `gem "aws-sdk-bedrock"` to its `Gemfile`.